Client-side fallback works through one API only: the Messages API. It is middleware in the Claude SDKs, code that runs around each request, and it retries a refused request on other models you list. Its status is beta, it covers select models, and it handles calls to the SDK's beta Messages methods, such as `client.beta.messages.create` in Python. Managed Agents has no support for it.